Grace, who builds materials for a sales team, puts three vendors' prices side by side on one slide. A rep points out that the numbers do not measure the same thing and asks when they were collected.

The competitive-brief skill in Anthropic's product-management plugin, in the anthropics/knowledge-work-plugins repository, warns about both problems. Pricing, it says, is hard to compare fairly, so a brief should note the caveats: different packaging, usage-based vs seat-based models (paying for consumption or paying per user), and enterprise custom pricing. Competitive analysis also has a shelf life, so a brief should note the date and flag the areas that change quickly.

For her slide, Grace would add a note on how each vendor packages and charges, mention any custom enterprise pricing, put the date on it, and mark what is likely to change soon.